**List Session Threads, Get Session Thread and Archive Session Thread**

List Session Threads, Get Session Thread and Archive Session Thread are operations in the Claude Managed Agents beta Sessions API, all located under a session's `threads` path. The first lists the threads of a session, the second retrieves one thread by `{thread_id}`, and the third archives one thread using `POST`.

```
GET  /v1/sessions/{session_id}/threads
GET  /v1/sessions/{session_id}/threads/{thread_id}
POST /v1/sessions/{session_id}/threads/{thread_id}/archive
```